A newly installed copy of Anthropic's Small Business plugin holds no record yet of its owner's writing voice. It has a worked example built around a sample owner, which shows what a finished profile looks like, and an empty spot reserved for the real one. The first real profile is written beneath the final heading, Profiles, in the shared file `voice-profile.md`.